# Inbox triage and reply drafting in Claude for Outlook

Claude for Outlook is an add-in that places Claude inside the Outlook inbox and calendar. It is generally available on the Pro, Max, Team, and Enterprise plans and is not offered on the Free plan. A Claude account is not always needed: when an organization sends its API traffic through an internal LLM gateway, Amazon Bedrock, Google Cloud Vertex AI, or Microsoft Foundry, people there can use the add-in without one. Claude Code uses the same gateway pattern.

Triage starts with a question such as "What needs me?" Claude reads the unread mail and its attachments in the user's own mailbox (shared and delegate mailboxes are not supported) and divides it into three groups:

1. **Action items for the user.** Each one carries a one-line reason.
2. **Items Claude can handle.** These are presented for the user's review.
3. **Noise.** The user can archive this group in one selection.

The second group holds messages such as those that call for a short acknowledgment. Each arrives with an action that Claude proposes, and the replies are written when the user gives the word, for example with "Draft replies for everything you can handle".

Drafting follows one rule for replies, reply-alls, and forwards alike: the text lands in Outlook's native compose pane and stays unsent until the user sends it. Claude makes a deliberate choice between reply and reply-all, and it gives a warning before adding a person who was not already on the thread.